`/rooms/{roomId}/device_profiles` is where the Zoom Rooms API keeps a room's device profiles. The Zoom plugin for Claude (anthropics/knowledge-work-plugins) lists six operations there in its Rooms reference. `GET` on the collection lists profiles and `POST` creates one. The `/devices` subpath gets device information. An individual profile, addressed by `{deviceProfileId}`, can be fetched, updated or deleted.

```
GET    /rooms/{roomId}/device_profiles                     getRoomProfiles
POST   /rooms/{roomId}/device_profiles                     createRoomDeviceProfile
GET    /rooms/{roomId}/device_profiles/devices             getRoomDevices
GET    /rooms/{roomId}/device_profiles/{deviceProfileId}   getRoomProfile
PATCH  /rooms/{roomId}/device_profiles/{deviceProfileId}   updateDeviceProfile
DELETE /rooms/{roomId}/device_profiles/{deviceProfileId}   deleteRoomProfile
```